A new hire at a parcel-tracking company runs `terraform plan` on the shared configuration and gets an error on the machine identities that the deploy pipeline uses. He worries that someone deleted them overnight.

His credential is the thing to check first. In the beta Anthropic Terraform provider on the Claude API, a login or federation profile lacking the `org:admin` scope can't see service account or federation resources, meaning types like `anthropic_service_account`, `anthropic_federation_issuer` and `anthropic_federation_rule`. A plan, apply or destroy that reaches them stops with an error, and the resources stay in Terraform state. The error is therefore no evidence that they are gone. His plain `ant auth login` simply can't view them; the provider block managing them needs a credential with `org:admin`.